# Worked example: migrating PHP session code to Claude API version 2026-10-21

A PHP application uses the Managed Agents beta and contains these lines, each importing the `Type` enum of its own class:

```php
ManagedAgentsTextBlock::with(text: 'Hello Claude!', type: Type::TEXT);

$event->type === Type::AGENT_MESSAGE->value;
```

In the PHP SDK for API version `2026-10-21`, those single-case enums are removed. A required `type` property with one possible value is a string whose default is that value.

The first line fails because `with()` has no `type` parameter any more, and PHP throws "Unknown named parameter" for the leftover `type:`. The second line refers to a removed enum case and becomes a string comparison:

```php
ManagedAgentsTextBlock::with(text: 'Hello Claude!');

$event->type === 'agent.message';
```

Positional calls to `with()` need a separate check. With `type` out of the parameter list, every argument that followed it moves up one position, so the old type value has to be removed from the call.

Two other places accept a type and now take only the string. One is `withType()`. The other is the `type` argument of `$client->beta->sessions->resources->add()`, which defaults to `'file'` and can be omitted.

Requests written as PHP arrays are the part to leave alone. They are unchanged by the migration and still need their `'type'` key, so a search that strips every type would break them. A text block in array form keeps both keys:

```php
['type' => 'text', 'text' => 'Hello Claude!']
```

Ruby hashes follow the same rule in the Ruby SDK v2.